An internal tooling team rolled out several Claude Code add-ons in one month: two skills, a plugin and a connection to an MCP server. Complaints about failed and declined requests followed, and the team's plan was to switch the add-ons off one at a time until the complaints stopped.

Claude Code's OpenTelemetry events can narrow the search first. Both `claude_code.api_error`, logged when an API request to Claude fails, and `claude_code.api_refusal`, logged when a request returns `stop_reason: "refusal"`, attribute the request to a skill, plugin, agent or MCP server. The attributes are `agent.name`, `skill.name`, `plugin.name`, `marketplace.name`, `mcp_server.name` and `mcp_tool.name`.

The team groups the two events by those six attributes and looks for the add-on that stands out. The attributes follow the same definitions and redaction behavior as on Claude Code's cost counter metric, so the team should allow for redacted values.